**Shape of the `attachments` list**

`attachments` is an optional list on a `results.jsonl` row, the per-case record of a `/claude-api hillclimb` loop on a Claude-powered app. Each entry is shown alongside the case's prompt and has this form, where `alt` is optional:

```
{kind: "image"|"file"|"url", ref, alt?}
```

The full viewer renders attachments, whereas the lite report does not and the `ref`'d files are opened directly. A second optional key, `meta`, takes an arbitrary dict that surfaces in the transcript header.